Hashes in place of connector server and tool names, together with a `body.length` attribute giving the message length, signal the reduced form of Claude for M365 diagnostic log records. A given tool always hashes to the same value. The add-in uses this form when an administrator-managed settings document delivers the OpenTelemetry collector and leaves tool inputs, the `toolDetails` category, unselected. Other custom collectors see the connector tool as `mcp__<server>__<tool>`, which is more specific than the `mcp_tool` shown on spans. The attribute holding this name is `tool_name`.